**Prerequisites for the Stage 6 monitoring loop**

The Stage 6 monitoring loop in Claude Academy's AI-native SDLC playbook, where a script watches a metric and invokes Claude on a breach, has four prerequisites:

- `intent.md`, which gives the loop a structured output to restart from
- Claude-accelerated PR reviews
- hooks as an action boundary
- a rollback path for CI/CD

The rollback path matters because the highest autonomy tier invokes it.